**What a listed MCP tunnel certificate tells you**

Three timestamps, a fingerprint and two IDs describe the sample certificate returned by List Tunnel Certificates, an Admin API beta endpoint that is deprecated in favor of `/v1/tunnels` on the Claude API. The timestamps are `created_at`, `expires_at` and `archived_at`. The certificate's own ID, such as `tcrt_01JmWq4ZxnBvR7tKpY2sLdH9`, sits in `id`, the MCP tunnel's ID in `tunnel_id`, and the fingerprint in `fingerprint`. One last field, `type`, labels the object as `"tunnel_certificate"`.